A freelance backend developer has three jobs waiting for a client's online shop. He needs a script that pulls records out of one system, reshapes them and loads them into another. He also needs code that talks to two web services, and code that receives incoming event notifications. He would like to produce all of it from Claude Code.

Fibtec's ETL Integrator plugin covers these kinds of work. According to its marketplace listing, it lets users generate ETL (extract, transform, load) scripts, REST and GraphQL connectors, and webhook handlers from Claude Code. The record-moving job maps to an ETL script, the two services map to a REST or GraphQL connector each, and the notifications map to a webhook handler.

The plugin does this by driving `etlgen`, a command-line client. The developer works in Claude Code, and ETL Integrator drives `etlgen` for the generation.